Following a single thread of a beta Managed Agents session, rather than the whole session, means passing the thread's ID in the Anthropic TypeScript SDK. A stream of the thread's events arrives as `BetaManagedAgentsStreamSessionThreadEvents`, and a list arrives as `BetaManagedAgentsSessionEventsPageCursor` from `GET /v1/sessions/{session_id}/threads/{thread_id}/events`. Sending is not offered at the thread level, since `send` exists only for session events. The two reading methods are `stream` and `list` under `client.beta.sessions.threads.events`.

```
client.beta.sessions.threads.events.stream(threadID, { ...params })
client.beta.sessions.threads.events.list(threadID, { ...params })
```